A product analyst is tired of watching each data question start with the same exploration of which tables exist and how they connect. He is designing a package to make these requests smoother and asks what to put in it.

The skill-creator skill, from the financial-analysis plugin of Anthropic's financial-services repository, gives a matching example of when to bundle a reference. References are documentation files in a skill that get loaded into context as needed. The example is a `big-query` skill for queries like "How many users have logged in today?" Analyzing it shows that querying BigQuery requires re-discovering the table schemas and relationships each time. The fix the guide proposes is a file documenting the table schemas, stored in the skill:

```
references/schema.md
```

What repeats here is the rediscovery of information, so the helpful resource is a document.